To send only the new turn's messages in the Claude API's beta Messages API, a request resumes from a previous response with `{"type": "continue", "previous_message_id": ...}`. To have the server hold a conversation's state in the first place, a request uses `{"type": "create"}`, and the state is kept under the `id` of the response. Both shapes belong to `BetaMessageThreadParam`, the type for server-held conversation state, called a Thread.